Staff who already log in with SAML, OIDC or AWS Identity Center can use that same federated login to get to Claude on the `bedrock-mantle` endpoint. Where does the identity provider get recorded? It goes in the trust policy of an IAM role that an administrator sets up. Access obtained this way comes in sessions of no more than 12 hours. Among the three authentication paths of Claude in Amazon Bedrock, this identity-federated one is called IAM assumed roles.